A single agent can accomplish a wide variety of tasks without loading all its context into one long system prompt. It can instead work from short descriptions of skills and tools, pulling in the full version of a skill, or finding a tool through tool search, only when needed. Anthropic says this avoids context bloat, takes away the main reason teams used to divide work among subagents, and can often be more effective than an orchestrator directing subagents. The technique is called progressive disclosure.